**`tool_choice: {"type": "none"}` for a single request**

Setting `tool_choice` to `{"type": "none"}` turns tools off for one Claude API request. The `tools` parameter stays exactly as it was. On models with preserved thinking, such as Claude Opus 5.6, this avoids invalidating the conversation's existing thinking, which removing definitions from `tools` would do.

```json
{
  "tool_choice": { "type": "none" }
}
```